`auth` is the required object that stores the secret and settings of a Claude Tag Bundle credential. Its `type` member names one credential type, and that type's fields go next to `type` in the same object, as in this `basic` example:

```json
{"type": "basic", "username": "YOUR_USERNAME", "password": "YOUR_PASSWORD"}
```

The Claude Tag API (beta, Claude Enterprise organizations only) can add, update and delete four types: `bearer`, `basic`, `gcp_service_account_key` and `oauth2_jwt_bearer`.